**Q: Must I resend a memory's whole text if all I want is a new file name?**

No, passing `path` alone is enough. The update call for a memory in a Claude Managed Agents memory store (beta) lets you change `content`, `path`, or both, and a changed `path` is a rename. This Python example moves a memory to an archive path and sends no content at all:

```python
client.beta.memory_stores.memories.update(
    mem.id,
    memory_store_id=store.id,
    path="/archive/2026_q1_formatting.md",
)
```

The call finds the memory by its ID, together with the ID of the store that holds it. Supply `content` alone to edit the text where it is, or include both fields to rewrite and rename in a single request.